**Can you walk me through how a bad website could actually abuse file uploads in Claude's browser use tool?**

The attack works because Claude writes the upload paths while it is reading untrusted pages. Suppose you enabled `file_upload` on `browser_toolset_20260801` and your executor accepts any path. A malicious page could direct the upload of any file the executor can read to a site the page controls.

The defense is a dedicated, allowlisted upload directory holding only the task's files, with every path resolved (symlinks and `..` included) and checked against it. There is a second route to close: if that directory is also the browser's download directory, every file a page causes the browser to download becomes uploadable. Keep the two directories separate.